`output_config.format` is the Messages API field that takes over from the deprecated `output_format` parameter for structured outputs. SDK spellings vary: `output_config.format_` in Ruby, `outputConfig.format` in Java and PHP, and `OutputConfig.Format` in C# and Go. On Claude Sonnet 5.6, `output_format` returns a 400 error unless the request carries the `structured-outputs-2025-11-13` beta header. Code migrating from Claude Sonnet 4.5 or Claude Haiku 4.5 should move the value to the new field.